Managed Agents has no server-side fallback. That feature, which lets the API rerun a refused request on a different model and return one response, exists only on the Messages API. Even there its status is beta and it covers select models. Two platforms carry it: the Claude API and Claude Models on Google Cloud (Anthropic managed). An app built on Managed Agents has to handle a refused turn by other means.